**Sums and series: three mental checks from the math-olympiad verifier patterns**

Several checks in `verifier_patterns.md`, a reference file of the math-olympiad plugin in Anthropic's claude-plugins-official repository, concern arguments about sums and the zeta function ζ(s).

Pattern 4 asks, "Would it prove a famous open problem?" The verifier specializes the claimed theorem to the most famous object in its class, such as ζ(s), the Ramsey number or the Collatz map, and sees whether a known open problem would be settled. A typical catch is a bound stated "for all Dirichlet series with property P" that would prove Lindelöf once applied to ζ. Such a proof has treated arithmetic input as generic. To locate the fault, the verifier finds the step that uses a generic property and asks whether the canonical hard instance really has it. According to the file, the gap is always where it doesn't.

Pattern 6, "Divergent sum behind analytic continuation", handles a divergent-looking sum that is said to be "bounded by ζ(s)" or similar. The claim "Σ 1/n ≤ ζ(1)" fails because ζ(1) is a pole, and the analytic continuation of a sum is not the sum. The test is to substitute the boundary value of the claimed range into the bounding function. A pole or ∞ at that point means the original sum diverges, whatever the continued function says elsewhere.

Pattern 22, "Absolute-sum gives O(K); compute the mean first", questions a verdict that Σₖ Xₖ = O(1) is too hard because the sum of |Xₖ| is O(K). The verifier separates Xₖ into mean plus fluctuation and computes the mean over the varying parameter. Where orthogonality or equidistribution makes that mean exactly zero, as Weyl equidistribution does in the file's example, the difficulty is √K terms or better, and the target there becomes Var = O(1).